**Q: There seem to be three ways to authenticate for Claude Managed Agents. How do I pick?**

Start from where the code will run. For local development against the Claude Managed Agents beta on the Claude API, the recommendation is to sign in with Anthropic's `ant` command-line tool:

```bash
ant auth login
```

Code that runs in CI, or on a server that has an identity provider, should use Workload Identity Federation instead. The third option is a Claude API key, supplied through the `ANTHROPIC_API_KEY` environment variable.

One project can therefore end up with two methods. A developer signs in through the CLI on a laptop, while the CI job for the same repository authenticates through Workload Identity Federation.